In the Claude marketplace, the Verified developer tier marks plugins from developers whose identity Anthropic has verified. One plugin that carries this tier is filed in both the Marketing category and the Websites category and deals with Search Console work for search engine optimization. Its maker is Automations.app, and its full listing title is Search Console Skills - Automations.app.